`no_searchable_history` is one value of the `recurrence` field on a nonconformance report (NCR) in the claude-for-manufacturing plugin, in anthropics/claude-plugins-official. Under the plugin's NCR contract, `root-cause-capa`, the skill that consumes the NCR, degrades on seeing it: the skill must state that history could not be searched and must never read the value as a first occurrence. If `prior_ncrs_found`, the count of earlier NCRs that the search found, is also above zero, the skill must say that prior NCRs exist and that whether a fix held cannot be judged.